Preparing a weekly review, an operations director sees register entries with no name and no date beside them and asks whether those count as late. Under the quality register record contract in the claude-for-manufacturing plugin, they do not.

`owner` is the person named as owner in the run. It is never guessed, and a null value reads *unassigned*. `due_date` is the next committed date: first the escape clock, which is the customer notification deadline from the nonconformance report, and then a customer-stated due date for the 8D investigation. A null `due_date` reads *no due date* and is never treated as overdue. Both `ncr-writeup` and `root-cause-capa` can write these fields. A filled row looks like this:

```yaml
owner: "Priya Raman"
due_date: 2026-08-14
```